**Q: What triggers `tool_name_conflict` in the Claude Messages API? I'm wiring up a couple of MCP servers alongside other tools.**

A name collision triggers it. The Claude Messages API returns `tool_name_conflict` with HTTP status 400 when a tool made available in `messages` takes a name that is already held by another available tool. The existing holder of the name can be either of two things: a tool of another kind, or a tool that belongs to another MCP server. With your setup, compare the name of the tool being made available against the tools from each of your MCP servers and against your tools of other kinds. The error's `details` object has the type `ToolNameConflictErrorDetails`.